**Questions and answers: when does an MCP client encode a header value?**

These answers follow the conformance tests of SEP-2243, the Model Context Protocol (MCP) proposal created 2026-02-04 for headers on the Streamable HTTP transport. The SEP is Final and serves as a historical record; the current specification governs. `Mcp-Name` is the standard header mirrored from `params.name` or `params.uri`. `Mcp-Param-{Name}` headers carry tool arguments marked with `x-mcp-header`.

*Does a tool name with punctuation need escaping?*
No. The client passes `my-tool-name` or `my_tool_name` as-is, and the server accepts either.

*What about a resource URI containing `%20` or a query string?*
It travels unchanged too. The tests use `file:///path/to/file%20name.txt` and `https://example.com/resource?id=123`.

*Is every string argument with a space encoded?*
Position decides. `"us west 1"` has only internal spaces and is sent as `Mcp-Param-Region: us west 1`, as readable as `Mcp-Param-Region: us-west1`. A leading space turns `" us-west1"` into `Mcp-Param-Region: =?base64?IHVzLXdlc3Qx?=`, and a trailing space triggers encoding as well.

*Which other strings get the `=?base64?{value}?=` wrapper?*
Those with a leading tab, a newline, a carriage return or non-ASCII characters. For instance, `"line1\r\nline2"` becomes `Mcp-Param-Text: =?base64?bGluZTENCmxpbmUy?=`, and `"日本語"` becomes `Mcp-Param-Text: =?base64?5pel5pys6Kqe?=`.

*Are numbers and booleans wrapped?*
They are written as plain text: `Mcp-Param-Count: 42`, `Mcp-Param-Value: 3.14159`, `Mcp-Param-Flag: true` and `Mcp-Param-Flag: false`.

*Does an empty string remove the header?*
It does not. An argument of `""` produces the header with an empty value, as in `Mcp-Param-Name: `.